Amazon Bedrock and Amazon Bedrock (bedrock-runtime) both offer Claude vision, the feature for sending images to Claude, as stable, under three constraints. First, the image source has to be base64, with the encoded picture placed in the request body; URL references and Files API `file_id` references are unavailable. Second, each image is capped at 5 MB, measured base64-encoded. Third, the total request size allowed is lower.